AI Fluency for Scientists (beta), a Claude Academy course, is written for working scientists in the life sciences. Its audience covers three kinds of researcher: those at the bench, those doing computational work, and those in clinical settings. The course has no prerequisite in AI, so someone who has never used an AI tool can enroll and begin.